A startup hook that works on your laptop but never fires in a Claude Code cloud session may be defined in `~/.claude/settings.json`; hooks in that user-level file remain on your machine. A settings file like your repo's `.claude/settings.json` is where SessionStart hooks are configured. The other startup mechanism isn't set in a settings file: you enter a setup script through the claude.ai/code environment dialog, or through the **Cloud environments** admin page when the environment is shared.